**If I stream a response from the Claude API, am I making lots of little requests, one per chunk?**

No. Everything in a stream belongs to a single request to Claude. Once streaming is enabled, Claude immediately sends back an initial response that tells you it has received the request and is starting to generate text. After that, a series of events arrives, and each event holds a small piece of the overall response. For the question "What is quantum computing?", the initial response might be followed by events carrying "Quantum", then "computing", then "is". You send the message once and read the events as they come in.